"Which of our services could sign in with their Google identity?" asks the lead of a concert-ticketing platform. Seat-map logic runs on Compute Engine, refund emails on Cloud Functions, and a fan Q&A bot on Google Kubernetes Engine. All three will call the Claude API.

For Workload Identity Federation (WIF), which exchanges a Google-signed identity token for a short-lived Claude API access token, the test is access to the instance metadata server. Any Google Cloud compute environment that can reach it may request a token for its attached service account. That group includes Cloud Run, Cloud Functions, App Engine, Compute Engine (GCE), and Google Kubernetes Engine (GKE) with Workload Identity.

All three ticketing services therefore qualify, provided the GKE cluster has Workload Identity enabled. Each one needs a user-managed Google service account attached, not the Compute Engine default service account.